Existing sessions in the NVIDIA OpenShell quickstart for Claude Managed Agents do not see edits to `policy.yaml`, whichever part is edited. The script `on-work.sh` reads that file when creating a sandbox, so only new sessions get the new policy. A sandbox that already exists can still have its network rules, and nothing else, altered individually. Such a change lands in about ten seconds on a running sandbox or at the next start of a stopped one, and it persists across stop and start. The command for it is `openshell policy update`.